**Q: V2 is the higher number, so the V2 sessions in the TypeScript Agent SDK can do everything V1 can and more, correct? I want to fork a session.**

That assumption is wrong. The V2 session API, the experimental `send()`/`stream()` interface in Agent SDK 0.2.x, does not cover every V1 feature. Session forking, which uses the `forkSession` option, requires the V1 SDK, and so do some advanced streaming input patterns.

V2 is also the one that went away. It is no longer supported, and TypeScript Agent SDK 0.3.142 removes `unstable_v2_createSession`, `unstable_v2_resumeSession`, `unstable_v2_prompt` and the `SDKSession` and `SDKSessionOptions` types. V1, built around `query()`, is the migration target, so write your forking code against it even if you are still on 0.2.x.